**I have a paper and its dataset ready in Claude.ai, but I'm not sure how to word the request so I get more than a vague "looks fine." What should I ask for?**

Name the statistics you want extracted and the format of the comparison. Ask Claude to go through the paper systematically, pull out every p-value, mean, standard error, sample size and test result, and run each analysis itself on the actual data. Then request three things per claim. A prompt like this works:

```
Go through the paper systematically and pull out every p-value, mean,
standard error, sample size, and test result they report. Then run each
analysis yourself using their actual data.

For each statistical claim, show me three things: what the paper states,
what you calculated from their data, and whether these match.
```